**Integration tests show 404s against our self-hosted Managed Agents server. Broken install?**
*Agent and session tests pass. The failures are the Messages API tests and the Dreams tests.*

Your install is behaving as expected. A self-hosted Claude Managed Agents server returns a `404` error for APIs outside Managed Agents, including the Messages API, and it returns `404` for Dreams as well. The two need different fixes. For the Messages API and other non-Managed Agents APIs, create a second SDK client that calls the Claude API or your inference provider, and send those requests through it. Dreams isn't available on your server, so delete those calls from your client and drop their tests.